**Q: Probe SDK integration misbehaving. What do I check first?**

The Probe SDK 5-Minute Preflight Runbook in the partner-built Zoom plugin (Anthropic's knowledge-work-plugins repository) starts with confirming the integration surface. That step has three questions.

First, is the use case web diagnostics? The step asks you to confirm that it is, and that you aren't dealing with the runtime for joining a meeting or session. Second, how much needs testing: only device checks, only network checks, or full diagnostics? Third, what is the renderer target strategy, meaning where video gets drawn: `video-tag` or a canvas-based renderer? Once those three are settled, the runbook moves on to required inputs and lifecycle order.